**Aggregating skill usage over several days**

For skill usage across a whole period, with one aggregated row per entity instead of a single day's figures, the Claude API offers rollup mode on `GET /v1/organizations/analytics/skills` (Claude Enterprise plan, `read:analytics` scope). The mode switches on when the request gives the first day of the range, which is itself included. That day goes in `starting_date` as a UTC YYYY-MM-DD value from 2026-01-01 onward. Leave out `date` in such a request, because only one of the two may be used.

```http
GET /v1/organizations/analytics/skills?starting_date=2026-02-01&ending_date=2026-03-01
```